**Q: A teammate sent me Gradle lines for the Anthropic Java SDK with Bedrock support, but my project is on Maven. How do they translate?**

The setup for Claude in Amazon Bedrock has two Gradle coordinates, `com.anthropic:anthropic-java:3.27.0` and `com.anthropic:anthropic-java-bedrock:3.27.0`. Each one becomes a Maven dependency:

```xml
<dependency>
    <groupId>com.anthropic</groupId>
    <artifactId>anthropic-java</artifactId>
    <version>3.27.0</version>
</dependency>
<dependency>
    <groupId>com.anthropic</groupId>
    <artifactId>anthropic-java-bedrock</artifactId>
    <version>3.27.0</version>
</dependency>
```

Declare both of them. They share the `groupId` `com.anthropic` and the version 3.27.0, and only the `artifactId` differs. After that, your Java code can reach the Messages API on the `bedrock-mantle` endpoint by giving the client builder a backend such as `BedrockMantleBackend.fromEnv()`.